Ahead of a Monday planning meeting, Wei, an engineering manager at a freight-logistics firm, asks what the revised plan document will contain and whether it will show who owns what.

The summary that the roadmap-update skill in Anthropic's Product Management plugin has Claude produce opens with a status overview: how many items are in progress, completed this period, and at risk. Roadmap items follow, each with its name and one-line description, status indicator, target timeframe or date, owner and key dependencies. Items are grouped by timeframe (Now / Next / Later) or quarter depending on format, or by theme/goal if the user prefers. A risks and dependencies part lists blocked or at-risk items, cross-team dependencies and items approaching hard deadlines. If this is an update to an existing roadmap, the summary also states what changed: items added, removed or reprioritized, timeline shifts and status changes.